**One set of thinking instructions for all Claude models?**

*I've always assumed thinking is prompted identically across Claude, so I keep one shared snippet. Any reason not to?*

That assumption doesn't hold, because Anthropic's per-model prompting guides list different thinking topics for different models. Claude Fable 5.1 (and Claude Mythos 5.1) has passing thinking blocks back unchanged. Claude Sonnet 5.6 has reducing thinking, while Claude Sonnet 5.5 has running without up-front thinking. The Claude Opus 5.5 guide addresses prompts written for thinking disabled. Claude Sonnet 5 and Claude Opus 4.8 share one topic, effort and thinking-depth calibration.

General thinking techniques exist too, and they apply to current Claude models unless a technique names a model. Compare your shared snippet with the guide for each model that receives it.